**Q: Newbie here. Why does an MCP request to Claude need something in both `mcp_servers` and `tools`? It looks like I'm saying the same thing twice.**

They do different jobs. In the Messages API, the beta MCP connector (for remote Model Context Protocol servers) has two components. The MCP server definition, in the `mcp_servers` array, holds connection details such as URL and authentication. The MCP toolset, in the `tools` array, configures which of that server's tools are enabled and how. In Python SDK arguments:

```python
mcp_servers=[{
    "type": "url",
    "url": "https://example-server.modelcontextprotocol.io/sse",
    "name": "example-mcp",
    "authorization_token": "YOUR_TOKEN",
}],
tools=[{"type": "mcp_toolset", "mcp_server_name": "example-mcp"}],
```

The shared name `example-mcp` ties the toolset to its server.